**How many MCP servers needed no migration when sessions were removed**

Nine in ten open source MCP servers, 90.0% of those sampled, made no application-level reference to the session ID and so required no migration. That figure came from an automated survey of 1000 randomly sampled repos, each classified by LLM analysis. It was cited as evidence about the reach of a change that is admittedly breaking: the removal of Model Context Protocol sessions in SEP-2567, created 2026-03-11.